**Q: I do a lot of research with Claude and I'd love somewhere to keep the good bits after a chat is over. A friend said the Craft plugin is meant for exactly that. Is she right?**

She is, going by how the plugin is described on the Claude Marketplace. The Craft listing says the plugin gives Claude "a persistent workspace", and it names four uses for that workspace: saving research, drafting content, tracking to-dos and organizing everything into folders. The stated purpose is "so your best thinking lives beyond the conversation." Saved research is therefore one of the uses the listing calls out by name, alongside drafts and to-dos.